**Choosing a credential that works on an SSH host**

A refused credential kind makes a remote Code session fail as it starts, except when a launcher starts Claude Code. One kind is accepted on a remote host for all providers: the credential helper. Amazon Bedrock Mantle additionally takes a bearer token. Microsoft Foundry takes in-app Entra ID sign-in or an API key, the Claude API takes Sign in with Claude Console or a static API key, and an LLM gateway takes single sign-on or a static API key. These rules govern SSH remote sessions in Claude Desktop on third-party (3P), which need version 1.40609.0 or later.